**Pull request description: seed the outcome at session creation**

*Stack: Claude Managed Agents (beta), Python SDK.*

**Summary.** Our dataset job made two calls: `client.beta.sessions.create(...)`, then `client.beta.sessions.events.send(...)` to deliver the outcome (the task plus the rubric that it is graded against). This change makes it one call.

**Why not set it as a parameter?** An outcome is not a field on `sessions.create()`. It is always an event. The event can, however, be placed in the session's `initial_events` array, where it follows identical rules and saves a round trip.

**After**

```python
session = client.beta.sessions.create(
    agent=AGENT_ID,
    environment_id=ENVIRONMENT_ID,
    initial_events=[
        {
            "type": "user.define_outcome",
            "description": "Build a CSV of supplier prices",
            "rubric": {"type": "text", "content": RUBRIC_MD},
            "max_iterations": 8,
        }
    ],
)
```

**Notes for reviewers**

- The event body is unchanged and uses all four fields: `type` is the string `"user.define_outcome"`, `description` is a string stating the task, `rubric` is required, and `max_iterations` is an optional integer.
- We keep `max_iterations` explicit at 8. Removing the line would drop the cap to the default of 3. Anyone raising it later must stay at or below 20.
- Do not append another `user.define_outcome` to the array. More than one fails the whole create with a 400, so no session would exist.

**Rollback.** Restore the two-call form: create the session without `initial_events`, then send the same dictionary with `client.beta.sessions.events.send(session_id=session.id, events=[...])`.